A developer at a small museum is writing a Windows kiosk where visitors watch a curator speak live from the storage vault. He has a window ready on screen and needs the curator's picture to appear inside it. With the Windows Zoom Video SDK, the answer is to subscribe to that person's video through their canvas, an object that each user in the session has. The Zoom plugin's video-sdk skill, part of Anthropic's knowledge-work-plugins repository, shows the call:

```cpp
user->GetVideoCanvas()->subscribeWithView(hwnd, aspect, resolution);
```

Here `user` is the curator's `IZoomVideoSDKUser`, and `GetVideoCanvas()` navigates from the user to the `IZoomVideoSDKCanvas`. The three arguments to `subscribeWithView` are `hwnd` for his window, then `aspect` and `resolution`. Timing matters, because the skill says to make this call once the video is on, in the `onUserVideoStatusChanged` callback.